**Q: Our proxy validates requests as an OAuth resource server. Which token does Claude Desktop on 3P send by default, and how do I get one with our proxy as the audience? We use Entra ID.**

By default it sends the ID token. In the `inferenceIdpOidc` object of Claude Desktop on third-party (3P), since version 2.7032.0, `bearerTokenType` is `id_token` unless you change it, and an ID token's audience (`aud`) is your `clientId`.

For a gateway, proxy, or server that validates as an OAuth resource server, set `bearerTokenType` to `access_token`. The access token's audience must then be that gateway, proxy, or server. With Entra ID, the requested scopes decide the audience, so add your proxy's API scope to `scopes`, for example `api://<server-app-id>/.default`.